**Glossary: five terms for controlling thinking in a Claude API agent**

**`thinking`.** The Messages request field that sets whether Claude thinks in thinking blocks. It is a separate setting from effort.

**Effort.** The setting at `output_config.effort` that decides how much work goes into the whole response. Turning it down cuts cost and latency, because the entire response shrinks, thinking included. Turning it up, and then steering thinking from the prompt, produces thinking that is more frequent or deeper.

**`max_tokens`.** The hard limit on output. Thinking and text draw on this one number, and Claude doesn't write past it. Each request in a tool loop has its own limit. One reading can surprise you: a request that uses server tools may call the model more than once, so its `usage.output_tokens` can exceed `max_tokens`.

**Task budget.** A target for an agent loop taken as a whole. Compare it with `max_tokens`, which is a hard limit but applies to one request at a time. A loop of ten requests has ten separate `max_tokens` limits, so a goal that concerns the full loop calls for a task budget.

**Executor.** When a request lists the advisor tool in `tools`, the executor is the side that the `thinking` field configures. The field does not reach the advisor.

This request fragment for Claude Opus 5.5 uses the first three terms:

```json
{
  "model": "claude-opus-5-5",
  "max_tokens": 16000,
  "thinking": {"type": "adaptive"},
  "output_config": {"effort": "medium"}
}
```

Here 16,000 tokens must hold both the reasoning and the answer. Changing `"medium"` to `"low"` scales both down, and changing it to `"high"` is the first step toward more thinking.